**What `usage.output_tokens` includes and what it leaves out**

`usage.output_tokens` on a Claude Messages API response counts text, thinking and tool calls for that request. To size a task budget, the beta advisory token allowance for an agentic loop, add it up across every request in the loop, then add the tokens of the tool results appended between requests. Measure with `task_budget` unset, as in this Python call:

```python
client = anthropic.Anthropic()

response = client.messages.create(
    model="claude-opus-5-6",
    max_tokens=4096,
    messages=[{"role": "user", "content": "Review the codebase and propose a refactor plan."}],
)
print(response.usage.output_tokens)
```